An online locksmithing course has a study assistant that calls `claude-opus-5-5` through the Claude API. Now and then a question is declined, and the developer wants the recovery logic in her own Python code, where she can log each step.

Claude Platform supports a retry written in the application: the code detects the refusal and sends the same request to a second model. Anthropic's Refusal responses reference lists the fields of a refusal, and the example "Retrying a refused request on another model" shows the pattern. If the first call used fast mode (`speed="fast"`), delete `speed` to retry at standard speed. Keep it only where you have fast mode on the second model, with any beta it needs.

```python
from anthropic import Anthropic

client = Anthropic()
request = {
    "model": "claude-opus-5-5",
    "max_tokens": 1024,
    "speed": "fast",
    "messages": [{"role": "user", "content": "How does a pin tumbler lock work?"}],
}
response = client.beta.messages.create(**request)

# Run this part only after detecting a refusal
retry = {**request, "model": "claude-opus-4-8"}
del retry["speed"]
response = client.beta.messages.create(**retry)
```